**Claude can read Outlook but has no way to send or edit**

When Claude searches your work email and files but offers no tools for sending messages or changing anything, admin setup may be incomplete. This can happen if you connected Microsoft 365 before the action tools, or the Teams ones, existed. Ask your admin for two things: consent from a Microsoft Entra administrator to the updated permissions, and enablement for your account by your organization. Both steps are required for the write tools of Claude's Microsoft 365 connector on a work or school account.